A data engineer wants to know whether a Claude model can run code in Anthropic's code execution tool, so she checks `capabilities.code_execution` in the response of `GET /v1/models`. That is the wrong field for her question, because the Claude API's beta Models API has two entries with that name.

The top-level `capabilities.code_execution` says whether code running inside the code execution tool can call the request's other tools. That ability is what programmatic tool calling relies on, as does dynamic filtering for web search and web fetch. Whether the model supports the code execution tool at all is reported in `capabilities.server_tools.code_execution`. She reads the nested field to learn if the tool is supported, and the top-level field only when her scripts need to invoke other tools from the request.